Zoom Meeting SDK development credentials work only for the developer's own account, according to the bot-authentication reference in the partner-built Zoom plugin (anthropics/knowledge-work-plugins). Using them for external meetings is listed there as a common mistake. The fix is to get production credentials, which a bot needs in order to join external meetings. Obtaining them involves a review that takes 4-6 weeks.